**Can I make Claude not even see the Bash tool, instead of letting it try and get refused?**

Yes. In the Claude Agent SDK, put the tool's bare name, with no pattern in parentheses, in the deny list:

```python
disallowed_tools=["Bash"]
```

With that entry, the `Bash` tool definition is removed from the request. The same approach works for other built-in tools: a bare name in `disallowed_tools` (Python) or `disallowedTools` (TypeScript) hides the tool from Claude entirely rather than denying its calls one at a time. A scoped entry such as `Bash(rm *)` behaves differently, because it leaves `Bash` available and denies only the matching calls.